**Q: How can I see the trace header the Python SDK sent to the Claude API? And does tracing need a special call style?**

Use `with_raw_response` in the anthropic Python SDK to reach the outgoing request, with a global OpenTelemetry tracer provider already registered:

```python
import anthropic

client = anthropic.Anthropic()
raw = client.messages.with_raw_response.create(
    model="claude-sonnet-5-5",
    max_tokens=100,
    messages=[{"role": "user", "content": "In one word, what is the capital of France?"}],
)
message = raw.parse()
print(message.content[0].text)
print(raw.http_response.request.headers["traceparent"])
```

`raw.parse()` gives you the message, and the last line prints `traceparent`, the header the Claude API reads to attach its spans under the SDK's span. Tracing itself needs no special style: a plain `client.messages.create()` produces the same span, and the raw form is only for viewing the header. SDK tracing is in beta.